**Worked example: one checkout project mapped to the Mercado Pago plugin's skills**

Suppose a developer working in Claude Code wants to add Checkout Pro to an online shop and has installed the Mercado Pago plugin, an integration toolkit from the Claude marketplace. The project breaks into four pieces of work, and each corresponds to one of the plugin's named skills. The sequence below is one illustrative way to arrange them.

1. **Building the checkout.** Checkout Pro is one of the products for which the mp-integrate skill acts as a wizard, so the integration itself falls to that skill.

2. **Receiving webhooks.** The shop also needs a receiver, the code that accepts incoming webhooks. From mp-webhooks the developer can get a receiver scaffold with HMAC validation, where HMAC means hash-based message authentication code. Should the receiver misbehave, diagnostics are the other half of what mp-webhooks provides.

3. **Preparing to test.** The developer wants to try the checkout with test data. Three things come under mp-test-setup for that purpose: test users, credentials and test cards.

4. **Checking the result.** With the code written, the developer wants it examined. The mp-review skill performs checks of two kinds, for quality and for security.

Had the project involved Bricks or Subscriptions in place of Checkout Pro, the first step would still map to mp-integrate, since its wizard covers those products too. Webhook work would remain with mp-webhooks, test material with mp-test-setup and checks with mp-review.